**`get_custom_budget` in the expense example**

`get_custom_budget` is a mock tool in the Claude Cookbook tutorial on Programmatic Tool Calling (PTC), a Python guide for the Claude API published November 24, 2025. It checks whether a specific employee has a custom travel budget exception; employees without one use the standard $5,000 quarterly limit. In the regular tool calling run, `claude-sonnet-4-6` received Q3 expenses for eight engineers and then called this tool for only six of them: ENG001, ENG003, ENG005, ENG006, ENG007 and ENG008. A call's input looks like this:

```json
{"user_id": "ENG003"}
```